Before recommending a code review plugin to her department, Grace, a developer tooling lead, wants some sense of how many people have installed it. She is looking at PR Review Toolkit, a suite of six agents for pull request review covering comments, tests, error handling, type design, code quality and code simplification. Its listing in the plugin marketplace on claude.com showed 114,856 installs. The same listing offers an install option and a link to view the plugin's source. Grace can put the 114,856 figure in her recommendation as the install count the marketplace displayed for PR Review Toolkit, and follow the source link if her colleagues want to read the plugin before adopting it.